**The site sees your executor, and the API sees your results**

When Claude opens a news site through a browser that your application hosts, the site observes your executor's network identity, because the request leaves from your environment. The article's text or a screenshot of it gets to the Claude API only if you place it in a tool result. No browser action runs on Anthropic's side. This division describes the browser use tool, added to a Messages API request as `browser_toolset_20260801`.